**Q: My MCP tool should look things up by ID or by name. How do I say that in the schema?**

Combine `oneOf` with `type: "object"` in the tool's `inputSchema`, the JSON Schema for its arguments. SEP-2106, a Final Model Context Protocol (MCP) proposal created on 2026-01-06, allows this pattern:

```json
{
  "type": "object",
  "oneOf": [
    { "properties": { "id": { "type": "string" } }, "required": ["id"] },
    { "properties": { "name": { "type": "string" } }, "required": ["name"] }
  ]
}
```

The first branch requires a string `id`, and the second requires a string `name`. Keep the top-level `type: "object"`, which is still mandatory. Before SEP-2106 this design was unsupported, since `inputSchema` allowed only `type`, `properties` and `required`. The SEP is a historical record, so the current MCP specification is authoritative.